**The Claude Code retention sweep**

The retention sweep is Claude Code's automatic cleanup of local data, deleting certain stored data after the period set by `cleanupPeriodDays`. Some data stays until someone deletes it. The sweep runs only when someone starts Claude Code. On a computer where nobody launches Claude Code, no sweep takes place and the data remains, which administrators of a HIPAA-ready organization need to account for when managing developers' machines.